Anthropic's AI-native SDLC playbook prescribes a fixed order for bug fixes with Claude: the failing test comes first. The engineer asks Claude to reproduce the bug as a test, run it, and confirm that it fails for the expected reason. That test is committed. Only then is Claude asked to make it pass without editing the test, with a hook on test files enforcing the restriction. In the playbook's words, "A test that existed before the fix, and that the agent couldn't rewrite, is proof the bug is gone."